**Worked Example: Narrowing a Paris Search with the Viator App for Claude**

This example follows a traveler using Viator, an app in the Claude marketplace on claude.com that is listed under the tagline "Book travel experiences around the world". The app lets people find and book activities by searching Viator's catalog of tours, attractions and experiences in natural language.

**Starting point.** The traveler opens the Viator listing, which has an "Add to Claude" button. The same listing names the two tools that the app provides:

```
get_experience_details
search_experiences
```

**The broad request.** The traveler has a city in mind and little else, so the first message asks for "things to do in Paris", the phrase that Viator's listing itself uses to illustrate a broad idea. The app asks for two things from a user, namely where they are going and what interests them, so the traveler also describes their interests.

**Narrowing.** The Viator app supports narrowing by destination, dates, price range and categories. In this case:

1. The destination is already set, because the request named Paris.
2. The traveler states the dates of the trip.
3. A price range is added to reflect the budget.
4. Categories are chosen to match the traveler's interests.

**Outcome.** The request that began as a general question about Paris now carries all four criteria. Viator's listing describes this movement, from a broad idea to options that fit a user's plans and budget, as what the narrowing makes easy.